A workshop instructor clears his agent environment between groups using the project's cleanup command. He assumes that everything from the last run is gone and wants to confirm what the command really removes before the next group begins.

In the Long-Horizon Coding Agent Demo (anthropics/riv2025-long-horizon-coding-agent-demo, archived after AWS re:Invent 2025), the command is:

```bash
make reset
```

LEARNINGS.md warns that it does not clear EFS, the storage at `/app/workspace/agent-runtime` that persists across container restarts. It deletes only three things: the git branch, the SSM parameters and the S3 buckets.

A stale `agent_state.json` therefore survives `make reset`. That file holds `desired_state: "pause"` after a normal completion, and it caused re-runs to be labelled `agent-complete` in about 7 seconds. The demo's applied fix has `bedrock_entrypoint.py` delete the file for fresh sessions, and the debugging checklist says to delete it manually if needed.